**Q: I wrote my own `autoMode.allow` list for Claude Code and left out `"$defaults"`. I believe the built-in rule about scheduled-task prompts survives that in recent versions. Does it?**

A: It does, starting with Claude Code 2.1.316. That release changed auto mode so that an `autoMode.allow` list without the `"$defaults"` entry no longer removes the built-in rule on scheduled-task prompts. Before the change, leaving `"$defaults"` out of the list removed that rule. The 2.1.316 changelog entry names only the rule on scheduled-task prompts.